`Transcripts stay for sessions in <path>` and `Transcripts may stay for any git worktrees` are two messages printed by `claude purge`, the Claude Code command that clears local data. Both say that session transcripts tied to git worktrees remain, or may remain, after the purge. The recovery has two steps. First, check that each worktree belongs to this project. Then run the command on every worktree that passes the check:

```bash
claude purge <path>
```